**Which names do I filter on to restyle messages and tool calls in Claude Code?**

I'm writing a mod that changes how the conversation looks, and I need the component names for `ui.render`.

**Answer:** Each part Claude Code already draws is a render site, and you select one with a matcher such as `{ component: 'ToolUse' }` as the second argument to `on`. For messages, tool calls, command output, and agent rows, the sites are:

| Site | What it is |
| :- | :- |
| `UserMessage`, `AssistantMessage` | A message in the transcript |
| `ToolUse` | A tool call's row |
| `ToolResult` | A tool call's result |
| `ToolGroup` | A collapsed group of calls |
| `CommandOutput` | The row a command printed |
| `AgentRow` | A subagent's or teammate's row in the agent panel |